**Was etoro's mobile project a full rewrite or a partial refresh? How long did it take?**

It was a full rebuild. Anthropic's case study says etoro moved its entire mobile app onto a modern React Native stack in months instead of years, with most of the new code written with Claude Opus 4.8. A small hybrid team of engineers and Claude shipped the complete replacement on time. CEO Yoni Assia called it the best app etoro has built, and he described how the daily work changed: "Engineers spend their day directing and reviewing instead of typing, and we were able to do a full rebuild in months instead of years."